**`parent_organization_child_detached`**

This activity type in the Claude Compliance API feed (`GET /v1/compliance/activities`) records that an organization was detached from its parent organization. `parent_organization_id` names the parent that the organization left. The detached organization itself is identified by `detached_organization_uuid`, which should be used instead of the deprecated `detached_organization_id`. The UUID field is optional and is not set on events recorded before it existed.